A split of 90% visual design to 10% essential text is the target for artwork that Claude creates from a written design philosophy, the aesthetic movement it drafts before making the piece. Ideas are to be carried visually, following the maxim "Information lives in design, not paragraphs," so the philosophy has to stress minimal words, artistic interpretation, spatial communication and visual expression. The ratio and the maxim both belong to canvas-design, a skill in Anthropic's anthropics/skills GitHub repository.